**A harmless-looking add-on next to an important one**

Diego, a startup founder, has carefully vetted the database tool connected to his AI agent. Then he adds a novelty weather tool from an unknown author, reasoning that a weather tool can only affect weather answers.

Both tools are Model Context Protocol (MCP) servers, and his reasoning fails because the trust domain of MCP servers is cumulative. Every server he configures shares the same model context. A malicious server can therefore influence how the agent uses the tools of every other server, including the database server he vetted.

Each install extends the surface that all the other servers are exposed to. Diego should judge the weather server by what sits beside it in his client's MCP configuration, and remove it from that configuration if he stops using it.